**Vote on our MCP spec change opened before the freeze. Grandfathered?**

No. SEP-3398, the Model Context Protocol release cycle proposal accepted on 2026-10-14, applies the rules in effect when a vote concludes, even if it began before a freeze. Scheduled votes have to conclude and pass before the applicable freeze, whether soft (2.5 months before release) or hard (1 month before).

Merge timing is a second check: an approval does not exempt a change from the freeze rules in force when it is merged. Past soft freeze, only corrections within the frozen scope can go ahead. Past hard freeze, a change must satisfy the emergency criteria and the full Core Maintainer voting requirements.